"No Surrender of Others' Freedom" is the title of section 12 of the GNU General Public License v3.0, reproduced for FFmpeg 7.0.2 in THIRD_PARTY_NOTICES.md of the anthropics/skills repository. Conditions that contradict the License do not excuse a licensee from it, whether they come from a court order, an agreement or elsewhere. A licensee who cannot meet the License and other pertinent obligations simultaneously may not convey the covered work at all. In its example, someone who agreed to collect a royalty for further conveying could satisfy both only by refraining entirely from conveying the Program.